**How to refresh a high-performing article**

The content-creation skill in Anthropic's marketing plugin says that high-performing content should be updated and refreshed regularly. The steps below arrange its SEO (search engine optimization) guidance into one possible pass over an existing article. The primary keyword is the single main keyword chosen for the piece, and secondary keywords are the 2-3 supporting ones.

1. Check the coverage. The skill aims for comprehensive treatment of a topic because, it says, search engines reward depth.
2. Look at "People Also Ask" for related questions, and answer those that the article misses.
3. Reshape suitable material for featured snippets. The three structures the skill names are definition paragraphs, numbered lists and tables.
4. Count the characters in the title tag. It should be under 60 and include the primary keyword.
5. Review the meta description, which needs the primary keyword, a length under 160 characters and wording that compels the click.
6. Compare the URL slug with the checklist's standard: short, descriptive and containing the primary keyword.
7. Confirm that the page has exactly one H1 heading and that it matches or closely reflects the title tag.
8. Read through the H2 and H3 subheadings. Each should be descriptive, with secondary keywords included where they sound natural.
9. Finish with the images. Alt text should describe the image and carry a keyword where that is relevant.